Six months of manual work shrank to 2 weeks for the task of ingesting legacy image libraries, according to an Anthropic case study. A legacy library is an existing collection of images, as opposed to the new images that clients upload each month. The comparison describes the digital asset management system of Wedia Group after the company integrated Claude to analyze and describe images.